**`disableMobileSimulatorTools`**

`disableMobileSimulatorTools` is a managed setting, set by an organization, that blocks Claude's simulator tools in Claude Code Desktop on macOS. Users can't override it from within the app. It affects Claude and leaves the person's access intact: the iOS Simulator pane (public beta), which streams the simulated device's screen, stays usable for your own taps. While the setting is in force, the pane shows "Claude's iOS Simulator tools are turned off by your organization." Getting the tools back requires asking your administrator to remove it.